**Self-test: five short questions on Managed Agents workflow runs**

Background: in Claude Managed Agents (beta), dynamic workflows let an agent write a workflow, a program that runs many agents in session threads. An inline agent is one the workflow defines itself. The session agent is the agent the session runs. Answer each question before reading on.

**1. Your session agent has a long system prompt. Does an inline agent follow it?**
No. An inline agent has the system prompt the workflow wrote. What it takes from the session agent is the model.

**2. The workflow left an inline agent unnamed. What name does it have?**
One the server assigns. Otherwise the name, like the description, is whatever the workflow gave.

**3. Can an inline agent hold a tool the session agent lacks, or use a tool under a different policy?**
Its tools, MCP servers, and skills are a subset of the session agent's, and each tool keeps its permission policy. It gets all of them, although the API makes no guarantee of that.

**4. `workflow_run.status_ended` arrives with a `result.type` your code has never seen. Later, another run's result has `type` `error` with an unfamiliar `error.type`. How do you record each?**
Record the first as a run that ended some other way. Record the second as an error, since an unknown error type is still an error.

**5. Twenty of a run's threads are working and you want them stopped. What do you do?**
Ask the agent to stop the run.